Zoho CRM, Zoho Books, and Zoho Desk in Claude for Small Business let an owner ask one question and get an answer drawing on all three, according to a partner statement published by Anthropic. Its examples are which deals are stalling, which invoices are overdue, and which tickets need a reply today. Another partner statement says the monday.com connector places items such as post-meeting action items on the owner's board with their context, assigns the right owner, and keeps track of progress.